**Plain system messages as reminders on the Claude API**

A plain system message is a `role: "system"` message without `clear_at`. It is the way to send Claude a reminder when the request doesn't include the beta header `mid-conversation-system-clear-at-2026-08-21`.

```json
{
  "role": "system",
  "content": "Run the linter before you report that a task is done."
}
```

Once sent, the message is left in place. Nothing ever clears it, so repeated reminders pile up in the conversation. For a model that takes no system messages, the reminder is written as a text block in the user message.